**Q: `a key is written twice`. Self-hosted Claude Managed Agents. I can't find any duplicated line, so what is it pointing at?**

Look at section names, not individual lines. This server log message means that the settings file has two sections with the same name. For example, there might be one `mail` section near the top that holds the host and port, and another `mail` section further down that holds the user name. No single value repeats, but the section does.

Merge the two into one section that contains the settings from both. If both copies set the same thing, decide which value you want and keep only that one. Then restart the server.